**Questions and answers on the Intercom MCP Server**

**What is it?**
The Intercom MCP Server is the server described in the Intercom listing in the Claude marketplace. That listing says it gives AI tools access to customer data from Intercom.

**Which customer data does it cover?**
Conversations, tickets and user data are the three categories that the listing names.

**How many tools does it provide, and what are they called?**
There are six. The two whose names mention conversations are `search_conversations` and `get_conversation`. The two whose names mention contacts are `search_contacts` and `get_contact`. The remaining two are `search` and `fetch`.

**Is it only for support staff?**
No, according to the listing. It says that access to this data lets teams throughout a business, and not just support, bring the data into their own workflows.

**What would teams use it for?**
The listing offers four examples. A team might use the data to spot bugs, to shape the product roadmap, to refine messaging, or to prepare for QBRs, meaning quarterly business reviews.

**What benefit does the listing claim?**
It says that every team can act with a clearer view of what customers need. In the listing's account, the server opens conversations, tickets and user data to AI tools, and that access is what lets teams beyond support put the data to use.